**Q: I went looking for the raw search output and the full FDA guidance text after a clinical-trial-protocol-skill run. I figured it archives everything it pulls. Doesn't it?**

It does not. The clinical-trial-protocol-skill in the anthropics/life-sciences repository follows a data minimization strategy in which each step summarizes aggressively. What it keeps is limited to the top results (5-10 at most), key facts and IDs such as NCT numbers and endpoint types, and concise rationales of 2-3 sentences. Three things are discarded: raw MCP query results, which the skill treats as not needed after analysis; full FDA guidance text, of which only excerpts and citations are kept; and lower-ranked search results.